**I want my TypeScript logs to include a clickable trace link for each Claude Managed Agents session. Our API key belongs to a team workspace, not the Default one. Does that matter?**

It does. The trace URL has this shape:

`https://platform.claude.com/workspaces/default/agents/sessions/${session.id}`

The `default` segment is correct only when the API key is in the Default workspace. Since yours isn't, replace it with your workspace ID:

```typescript
const workspaceId = "your-workspace-id";
console.log(
  `Trace: https://platform.claude.com/workspaces/${workspaceId}/agents/sessions/${session.id}`,
);
```

`session` is the object returned by `client.beta.sessions.create`, and its `id` fills the last segment of the path. You can print the link right after that call returns.